**Copying an older response, and the new name for `/fork`, in Claude Code**

An assistant response from a few turns back can be copied in Claude Code by counting backward from the latest one and giving that number to the copy command, in the form `/copy N`. The index is optional and arrived on March 17, 2026 with release 2.1.77. People used to typing `/fork` could keep doing so after that release, since it remained an alias, but the command was renamed `/branch`.

```
/copy 3
```